An insurance-quoting company on Claude Enterprise wants its Claude setup in Slack kept in code. An engineer exports the needed key as `ANTHROPIC_API_KEY` and plans to add resources to a shared Terraform configuration.

The Anthropic Terraform provider's `anthropic_beta_claude_tag_*` resources manage Claude Tag in Slack for a Claude Enterprise organization. Like every `beta_` type, they call a beta API. They take an Enterprise Admin API key instead of the credentials that the workspace or Managed Agents resources accept.

Give them a separate configuration or their own provider block, with `organization_id` pinned to the Claude Enterprise organization. In a shared configuration, set `profile` in each of the other provider blocks. Without it, those blocks can pick up the Enterprise Admin API key from `ANTHROPIC_API_KEY`. A `profile` in the block prevents that, because the provider checks it before the environment variable.